**Repeated 404s from the Security posture endpoint must mean the organization was deleted, right? It answered our Compliance API calls fine until recently.**

Deletion is only one possibility. For an organization that used to return a 200 and now returns a 404 on several runs in a row, the causes include:

- The Security posture page was turned off for the organization.
- The organization was deleted.
- Your access ended for that organization.
- Security posture ended for that organization.
- The endpoint ended for that organization.

To narrow it down, ask someone with access to the Security posture page whether it was turned off, and contact your Anthropic representative if it wasn't. Keep calling the organization in your daily check either way, since it may return a 200 again.